**Test plan for a paused-compaction handler**

Scope: Python code that uses threshold compaction on the Messages API (beta header `compact-2026-01-12`, model `claude-opus-5-6`) with `"pause_after_compaction": True` in its `compact_20260112` edit. The pause lets the code reinsert recent turns verbatim after the `compaction` block, which holds the summary of older context. The handler locates that block like this:

```python
compaction_block = next(
    (block for block in response.content if block.type == "compaction"), None
)
```

**Case 1: blocked summary.** Feed in a response that contains a `compaction` block and has `stop_reason` equal to `"refusal"`. The handler must still notice the block. Code that tests only for `stop_reason == "compaction"` fails here, because a blocked summary reports `"refusal"`.

**Case 2: no summary.** Give the block `content` of `None`. Expected: the history is left intact and the follow-up request carries all of it.

**Case 3: mixed assistant turn.** The kept assistant turn has text, a tool block, a `thinking` block and a `redacted_thinking` block. Expected: text and tool blocks survive unchanged, and both thinking types are gone.

**Case 4: thinking-only turn.** After removal nothing remains, so the assistant turn must be dropped from the rebuilt list.

**Case 5: running async call (async tools only).** The latest `tool_result` for a call before the block has `status: "running"`. Expected: the original messages are kept, the response is appended, and the request continues.

**Case 6: orphaned result (async tools only).** One of the kept messages answers a call made before the kept messages. The expected outcome matches case 5.